Maryam Hinds writes data pipelines in VS Code with Claude Code. She reloads the window often, sometimes mid-task; she dislikes finding her editor groups locked; and she wants one place to see what Claude remembers.

The VS Code extension in Claude Code 2.1.274 covers all three. A step interrupted by a window reload now continues and is labeled in the chat; the "Claude Code: Continue After Reload" setting turns this off. The new `claudeCode.lockEditorGroups` setting stops Claude from locking the editor groups it opens in.

The Customize menu also gained two entries. Memory shows the auto-memory toggles, the saved memories and the memory folders. Instructions edits the CLAUDE.md files. Maryam keeps reload continuation on, uses `claudeCode.lockEditorGroups` to stop the locking, and checks Memory from the Customize menu.